**Blocking a tool call regardless of mode or hook approval**

To stop a tool call in a Claude Agent SDK app so that neither `bypassPermissions` mode nor a hook's `allow` can let it through, the developer needs a check that holds in both situations. A matching call should also end there, with no `canUseTool` callback consulted. Deny rules behave this way, and they are supplied through `disallowed_tools` or through a settings file that the SDK loads.